**The Linear × Claude Managed Agents bridge**

The Linear × Claude Managed Agents bridge is a stateless webhook bridge kept in the `managed-agents/linear` directory of the anthropics/claude-quickstarts GitHub repository. It works in three steps. A Linear `AgentSessionEvent` arrives, and the bridge creates a Managed Agents session that carries routing metadata. The `session.status_idled` webhook then signals that the agent's run is done. Finally, the bridge posts the agent's reply back to Linear with `createAgentActivity`.

```
AgentSessionEvent → session (with routing metadata) → session.status_idled → createAgentActivity
```